Tamara, a freelance data analyst, signed in to Claude Code one morning and worked all day without trouble. At some point her terminal had printed this line on stderr:

```text
Make this change again later: /home/user/.claude.json could not be updated, so it applies to this session only.
```

She wondered whether the sign-in had worked. It had, but only for that session. The notice means Claude Code could not save a change to `~/.claude.json`, its config file. Changes of this kind include a sign-in or an answer to a trust prompt.

The remedy is to repeat the change in a later session. Tamara runs `/login` again the next time she starts Claude Code. If the unsaved change had been her answer to a trust prompt, she would answer that prompt again.